A dependency install that failed or timed out for a Claude Code plugin can be retried by updating the plugin, either from `/plugin` or in the shell with a command such as `claude plugin update formatter@my-marketplace`. Should the second attempt fail too, its output states why. With `CLAUDE_CODE_DISABLE_NONESSENTIAL_TRAFFIC` set, no retry happens, and the update only says that the plugin is at its latest version. The note marking this unfinished but runnable install is `The packages it lists are not installed`, and it supplies the update command to use.